**Cyber Verification Program on Amazon Bedrock**

The Cyber Verification Program (CVP), one of the programs through which organizations are granted restricted Claude access, has limited availability on Amazon Bedrock. An admin who is moving a Claude Enterprise organization to Claude Desktop on a cloud provider, and who intends to use Bedrock, should check who is eligible before counting on CVP there. Eligibility is described in the Cyber Verification Program article in the Claude Help Center.